For categorizing transactions, reconciling accounts and managing bills in QuickBooks, Claude users can add a plugin built for those jobs. Its name is Intuit QuickBooks in Claude, and it falls under Claude's Plugins feature. The news that it could be added came from Anthropic through an entry in the Claude changelog on claude.com.